How quickly a gap can be repaired determines the next step for a Claude offering with product-enforced limits. A gap in the limit should be fixed. One that can't be fixed promptly means the builder treats the offering as promptable instead of non-promptable, with the requirements listed in "Requirements for promptable and non-promptable offerings." This rule is the guardrail "Fix gaps in the limit."